**Reporting unfinished, finished and failed tool calls to Claude**

A tool call can be in progress, done, or ended by an error, and the Claude API has a value for each state. Work in progress, with further results to follow, is marked `running`. Finished work is marked `completed`, although omitting both `status` and `is_error` says the same thing. An error ending is marked `failed`, which is equivalent to `is_error: true`. All three belong in the `status` field of a `tool_result` block, and no other values exist.

```json
{
  "type": "tool_result",
  "tool_use_id": "toolu_01",
  "content": "227 passed, 1 failed: test_login",
  "status": "completed"
}
```